**Q: What exactly gets verified before /signature-request sends a contract out?**

Seven things, listed in the pre-signature checklist of the /signature-request skill in Anthropic's Legal Productivity Plugin (anthropics/knowledge-work-plugins). They are to be verified before the document is routed for signature:

```markdown
## Pre-Signature Checklist

- [ ] Document is in final, agreed form (no open redlines)
- [ ] All exhibits and schedules are attached
- [ ] Correct legal entity names on signature blocks
- [ ] Dates are correct or left blank for execution date
- [ ] Signature blocks match the authorized signers
- [ ] Any required internal approvals have been obtained
- [ ] Document has been reviewed by appropriate counsel
```

A date left blank is acceptable when it is reserved for the execution date. The skill does not provide legal advice, and review by appropriate counsel is itself a checklist item.